**Q: Check Open (T) and Check Close (T) in TRES Finance Ledger Reconciliation. What are they?**

A: Both columns sit on the Historical Token Reconciliation tab of the Ledger Reconciliation report. The playbook of the TRES Finance plugin's `tres-report-analyzer` skill explains that a non-zero value in either one means the on-chain balance differs from the book balance. It calls these gaps open drift and close drift, and it tells Claude to report how many assets have open drift versus close drift, along with the largest drift amounts. The Historical Fiat Reconciliation tab gets the same analysis, expressed in fiat terms.